**How many credentials fit in one Managed Agents vault?**

*I was planning one big vault holding every customer's tokens, a few hundred in total. Is there a cap?*

Yes, a vault in Claude Managed Agents (beta) holds at most 20 credentials, so several hundred won't fit. A vault is the collection of credentials associated with an end user, which points to creating one per customer. With the Python SDK, where `client` is the SDK client:

```python
vault = client.beta.vaults.create(
    display_name="Alice",
    metadata={"external_user_id": "usr_abc123"},
)
```

The optional `metadata` maps the vault back to your own user records. Each customer's vault then has room for up to 20 credentials, and you pass its ID in `vault_ids` when creating that customer's session.